Malik wants to see how his own Claude Code plugin behaves alongside one that a colleague sent him as an archive. His plugin is a folder, hers is a `.zip`, and he is considering merging the two by hand.

The `--plugin-dir` flag makes merging unnecessary. When starting `claude` from the shell, it takes either a plugin's root directory (the plugin's own directory, which holds folders such as `skills/`) or a `.zip` archive of it. The flag can be repeated to load several plugins, and the two forms can be mixed in one command:

```bash
claude --plugin-dir ./my-first-plugin --plugin-dir ./other-plugin.zip
```

Both plugins load for that session only, with no installation. Because plugin skills carry the plugin name as a prefix, such as `/my-first-plugin:hello`, two plugins can each provide a skill with the same name without colliding.